**A short link led somewhere the filter never checked**

The vocabulary agent in a language-learning app is meant to read one online dictionary. Its developer wrote a function that rejects other domains, yet Claude ended up on a forum after clicking a shortened link in an entry.

That function was passed as `url_policy` (TypeScript: `urlPolicy`) to the browser toolset, a beta class in Anthropic's Python and TypeScript SDKs. The SDK calls the policy before each `navigate` to a URL, and those calls are the only thing it sees. A link Claude clicks, a redirect, and the requests a page makes on its own all go around it.

Keeping the agent on the dictionary therefore takes a second layer. The driver, the developer's code that operates the browser, has to intercept those requests and page loads itself.